**We assemble `messages` by hand and prune old turns as the chat grows. A sister team uses the Claude Agent SDK. Who has work to do for Claude Fable 5.2?**

On conversation history, you do. Nothing changes where Claude Code, claude.ai, Claude Managed Agents or the Claude Agent SDK manages the history. On Claude Fable 5.2, sending thinking blocks back after editing what came before them returns a 400 error, so code that builds `messages` itself should follow these rules:

- Keep the history append-only.
- Freeze `system` and `tools` for the session.
- Make instruction and tool changes with mid-conversation system messages, where your platform has them.
- Replace your pruning with server-side compaction or context editing.